**Q: Couldn't I just drop `failIfUnavailable` from our Claude Code sandbox policy so native Windows users keep working as normal?**

Claude Code will start, but things may not work as normal. If you remove `sandbox.failIfUnavailable` or set it to `false`, Claude Code launches on native Windows yet can't sandbox commands there, since Bash sandboxing on Windows runs only in WSL2. The effect differs by tool:

- **Bash tool:** commands run unsandboxed.
- **PowerShell tool:** if your policy also sets `sandbox.allowUnsandboxedCommands` to `false`, commands don't run at all, apart from some excluded commands.

The PowerShell case deserves attention because on most computers without Git for Windows, PowerShell is the only shell Claude has. On those machines, Claude would be left able to run only some excluded commands.